**Q: I've avoided having Claude write my replies in Outlook because I heard the reply goes out as soon as it's written. True? And will it sound like me?**

That is mistaken. When Claude for Outlook drafts a message, it places the draft unsent in Outlook's compose pane, so the text is there for you to read before it goes anywhere. This applies to all three kinds of response it drafts: replies, reply-alls, and forwards.

On tone, the add-in can write in your voice, provided that you let Claude learn it. Claude for Outlook is generally available on the Pro, Max, Team, and Enterprise plans and through a third-party platform connection, but not on the Free plan.